**"Word for word" means it's the stored original, doesn't it?**

*I told my Claude Managed Agents agent to print its dynamic workflow word for word, and it did. I was about to label the file "workflow as executed".*

Pick a different label. The agent in Claude Managed Agents (beta) isn't fetching a stored document when it answers that request. It writes the workflow out again from its own context, so the printout is the agent's copy and not a record of what ran. Say so when you share it. To test the copy, compare its phase names with the `workflow_run.created` event of that same run, remembering that the event cuts names to 64 characters. If the names don't match, rely on the run's events and threads.